**So CursorBench just grades whether the model's fix is correct?**

Not only that. In Anthropic's July 2026 customer story, the right answer on CursorBench, Cursor's internal benchmark, is described as table stakes. What Nate Schmidt's team scores is whether the model understood what it was being asked. Schmidt contrasts this with many evals, which hand over a well-defined problem and its constraints, and says prompts from real users don't really look like that. In his words, "The model has to infer that the user has a problem and what they're trying to convey, identify the root cause, fix it, validate the fix, and report back."